After fixing a formatting error, the developer of a meal planning app stripped all follow-up text from every tool reply. Now the cook's late remark, "make it vegetarian", can no longer travel with the pantry lookup result.

The fix went too far. The rule that a reply may contain only `tool_result` blocks applies just while programmatic tool calls are pending, meaning calls made by Claude's code in a code execution container (tool version `code_execution_20260120` or later, on supporting models such as `claude-sonnet-5-5`). Such calls show `"type": "code_execution_20260120"` in the `caller` field of the `tool_use` block. When answering regular client-side tool calls on the Claude API, text may follow the results:

```json
{
  "role": "user",
  "content": [
    { "type": "tool_result", "tool_use_id": "toolu_01", "content": "rice, lentils, onions" },
    { "type": "text", "text": "Make it vegetarian." }
  ]
}
```